A market-research app shows a status board with one card per helper agent: new, working, waiting or finished. The first version polled every helper on a timer to refresh the cards.

Claude Managed Agents (beta) already pushes these changes on one connection. The session-level stream at `/v1/sessions/{session_id}/events/stream` is the primary thread, a condensed view of activity across all session threads, where each agent has a thread of its own. Four lifecycle events there map onto the board:

| Event | Card update |
| --- | --- |
| `session.thread_created` | Add a card, using `session_thread_id` and `agent_name` |
| `session.thread_status_running` | The thread started activity |
| `session.thread_status_idle` | The agent awaits input, and `stop_reason` says why it stopped |
| `session.thread_status_terminated` | The thread takes no more input |

Reading that single stream lets the app create and recolor cards as events arrive, and show the `stop_reason` on any card that is waiting.